**Questions and answers: how anthropic-sdk-python prepares for change**

The API spec, exception messages and the minimum Python version can all move. CLAUDE.md, the contributor guide for Anthropic's Python SDK, has rules for each.

*How do maintainers learn that a dispatch chain misses a new variant?*
The chain ends with `if TYPE_CHECKING: assert_never(x)`. The type checker reports the new variant to maintainers, and at runtime the line does nothing. Multi-type checks use `isinstance` with a tuple.

*Why not call `assert_never` unconditionally?*
A value unknown to the installed SDK version would then raise in the user's code, so the guide forbids the call outside `TYPE_CHECKING`.

*Does that mean `TYPE_CHECKING` is used freely?*
Not for imports. An import goes under it, or an annotation gets quoted, only when there is a real import cycle or an optional dependency.

*What catches a hand-written list that falls behind generated code?*
A tripwire test, which fails when codegen adds something that the list lacks. For streaming accumulators, these are `test_message_delta_fields_are_all_accumulated` and the `TRACKS_TOOL_INPUT` exhaustiveness test. Contributors keep the beta and stable versions passing and write a tripwire for each new hand-written list.

*Can code branch on an exception's message?*
No. The text of a `TypeError`, or of any other exception, changes without notice, so matching on it is never used to tell cases apart.

*What about features that depend on the Python version?*
A `typing_extensions` backport is preferred to version-gated code, since a gate is easy to miss when the floor moves.